**We already moved our chat widget to Claude Haiku 5.5, so I guess there's nothing left to tune for speed?**

Model choice is only one of the ways to reduce latency. Claude Haiku 5.5 is rated Fastest relative to the current lineup, and three other options remain:

* **Effort level:** the `effort` parameter steers how deeply Claude Haiku 5.5 thinks, and its default on the Claude API is `medium`.
* **Prompt shaping:** actual latency depends on prompt length and output length, along with thinking effort.
* **Streaming:** streaming the output is another way to get faster responses.

Anthropic's Reduce latency guide covers choosing a model and effort level, shaping prompts, and streaming output.